Inbound dependencies are what Check 6 of the code-modernization plugin's modernize-preflight command calls the blast radius: things outside `legacy/$system` (the legacy code folder) that depend on code inside it. The command greps sibling manifests for references into the folder and lists the nodes they use. Because migrating such a node in place breaks each outside consumer, it says every one needs an explicit decision before any in-place change: keep it buildable for old and new consumers during the transition, widen the scope to include the consumers, or schedule the break.